**Q: A colleague told me protocol drafting with Claude won't work unless PubMed is hooked up. True?**

Your colleague is mistaken. The PubMed connector is optional context when drafting a clinical trial protocol with Claude. Adding it lets Claude search published studies, so connect it if you want Claude to look through the literature.

The mix-up may come from the connector that is required: the Clinical Trials connector, which searches ClinicalTrials.gov. The other required pieces are the sample Clinical Trial Protocol skill, your protocol template as a Markdown (.md) file, and your internal documents, prior clinical data and preclinical data on the drug, with personal health information left out.